`vaults->credentials->update` and `sessions->resources->update` rotate different secrets in the PHP SDK for Claude Managed Agents (beta). The first changes an MCP (Model Context Protocol) OAuth credential stored in a vault. The second changes the token of a GitHub repository mounted on a session, through the camelCase argument `authorizationToken`. At session creation that same token is set with the snake_case array key `authorization_token`.

```php
$client->beta->vaults->credentials->update(
    $credential->id,
    vaultID: $vault->id,
    auth: [
        'type' => 'mcp_oauth',
        'access_token' => 'xoxp-new-...',
        'expires_at' => '2026-05-15T00:00:00Z',
        'refresh' => ['refresh_token' => 'xoxe-1-new-...'],
    ],
);

$client->beta->sessions->resources->update(
    $repoResourceId,
    sessionID: $session->id,
    authorizationToken: 'ghp_your_new_github_token',
);
```